**Q: All my test configs share the same long system prompt, so the first Claude run warms the prompt cache for the rest. Correct?**

You can't count on that. The prompt cache is per-model, and on the Messages API the top-level effort setting shapes the rendered prompt, so cells (model and effort combinations) in a cost walk can't be relied on to share cache. Treat the cost readings from the walk as cache-cold.

Production will therefore be cheaper than the walk's numbers by the cache rate. You have two ways to handle it: warm each cell before measuring, or annotate the readings as cache-cold so nobody mistakes them for production cost. A nonzero `cache_read_input_tokens` in the responses shows that a run is reading from cache.